**Claude Science**

Claude Science is Anthropic's product for running three kinds of work in Claude: literature reviews, data analyses, and computational workflows. It's the one to set up when what a person wants from Claude is to analyze literature and data, for example reviewing the literature on a topic or running an analysis of a dataset.